**Q: How specific is an agent-written incident report supposed to be? I'm picturing "errors went up, please investigate."**

It is far more concrete than that. In the AI-native SDLC playbook's example, Claude runs as a monitoring agent and writes an `intent.md`, the playbook's planning document, about an insurer's claim status endpoint. Its Problem section gives the breached reading against the baseline: a 5xx rate of 1.9% at 14:00, where the 30-day mean is 0.2%. It names release 4f2c9e1, which went out at 13:52, and the exact change: `CACHE_SECONDS` in `StatusPanel.tsx` went from 60 to 0.

Limits come with citations. The claims-core system's cap of 50 requests a second is attributed to `CLAUDE.md`, and the Constraints section cites the panel's `spec.md` (R4), which allows status to be up to 60 seconds old.